**Checks that cross workflows**

A check needed across several workflows has to be invocable from any context, so tying it to one producing skill is the wrong fit. A pre-commit security scan and license-header verification across a repo are examples Delba de Oliveira gives of cross-cutting checks. In her article of July 22, 2026 on Claude Code verification loops, she recommends passing over embedding, where the check fires inside a single skill, and writing these checks as standalone skills.